The Components Catalog in the Zoom plugin's Message Card Components Reference, part of Anthropic's knowledge-work-plugins repository, sorts the building blocks of a Zoom Team Chat chatbot message into four categories. Text components are `message`, `header` and `styled_text`. Interactive components are `actions`, `dropdown` and `form_field`. Layout components are `section`, `fields` and `divider`. The media category has a single member, `attachments`. Each of these names is the value that a component puts in its `type` field.